A developer of a recipe-research agent wants it to read pages from a cooking site. He plans to permit the site for page reading only, expecting that scripts the agent runs in its container will stay cut off from it.

Claude Managed Agents does not separate the two in `allowed_hosts`. In an environment, the template for an agent's container, `limited` networking uses that one list for both the sandbox and the `web_search` and `web_fetch` tools, which run on Anthropic's servers. A host added to `allowed_hosts` for the sake of those tools is also open to the sandbox.

```json
{
  "networking": {
    "type": "limited",
    "allowed_hosts": ["www.example.com"]
  }
}
```

With this block, `web_fetch` can be permitted to read `www.example.com`, and code in the sandbox can reach that host as well. He should list only hosts he accepts for both uses.